**Does Anthropic bundle a default driver or a starter URL allowlist with the browser and computer toolsets, or is that on us?**

That's on you. The beta browser and computer toolsets in the Claude Python and TypeScript SDKs connect Claude to an environment you bring. Four things are absent from the SDK: the browser, the desktop, a ready-made driver (the code that operates the browser or desktop), and a URL policy (your check on where `navigate` may go).

For the driver, you can take one from a partner integration, or implement your own with a browser automation library such as Playwright when no provider's driver fits. You also write the URL policy yourself. The SDK runs the checks you configure, passes approved calls to your driver, and builds each `tool_result`.